Where does the system prompt go when a Rust program defines a Claude Managed Agents (beta) agent? It is set on the finished params value, and so is the toolset, while the agent's name and model are given earlier, to the builder. Splitting the code into two statements shows the boundary, which is the `.build()` call on `AgentCreateParams::builder()`. Here `toolset` holds the agent toolset params.

```rust
let base = AgentCreateParams::builder()
    .name("Coding Assistant")
    .model("claude-opus-5-6")
    .build();
let params = base.system("You are a helpful coding assistant.").add_tool(toolset);
```